Knowing that a few Claude API tasks take far longer than the rest does not yet say what to change. The first step is to find out why those slowest tasks, the p99 tail, are slow. That cause decides which lever suits the workload, and the candidates for bounding the tail are limits (on tokens, calls or seconds), retries and hedges.